Before any request can be sent from a developer's own machine to Google's managed Claude offering, two things should be in place: an installed gcloud CLI, which is needed for local development, and a Google Cloud project with the ability to use Agent Platform. Both are setup requirements of Claude Models on Google Cloud (Google managed).